# The "Another organization's External Storage" check in Enterprise Frontier Safeguards

Customer-owned storage in Enterprise Frontier Safeguards (EFS), a beta feature, places a workspace's Sealed Safety Data in your own Amazon S3 bucket. An External Storage is Anthropic's record of such a bucket, as opposed to the bucket itself. One check in the Claude Console's **Test setup** step has a message that begins "Another organization's External Storage".

Two situations make this check fail. Either another Anthropic organization has used part of the setup, or the bucket name is in use in a different AWS account. Storage destinations that belonged to a deleted organization can also count.

Earlier use of your AWS account by another organization does not force you to give the account up. In that case, confirm that you deployed the file that the **Connect storage** dialog gives you for this bucket, and test again. When the test still fails, or when no other organization has used the account, the remedy is a new bucket name with a key and roles of its own. Begin that attempt from **Connect storage**. **Finish setup** retains the AWS account and bucket name that you entered, so it cannot take a new name. If the new bucket fails the same way, tell your Anthropic account team.

The same message can appear later, when you select the bucket for a workspace and save. If it is the only failed check, the response depends on the setting that carries the error. Under **Sealed Safety Data storage**, use a new bucket name with its own key and roles, and start again with **Connect storage**. Under **Safety Case and Transcript storage**, the setting that sends Transcripts and Safety Cases to your bucket, contact your Anthropic account team.